Don't assume that Claude Opus 5.6 data will show up in your bucket if you call the model through Amazon Bedrock, since it might not be written there. The bucket isn't a precondition for Zero Data Retention (ZDR) on that model and platform either: a customer who is eligible can qualify without owning one. Both points describe how Anthropic's beta Enterprise Frontier Safeguards (EFS) differs on Amazon Bedrock.